A manufacturer is rolling Claude out to several hundred Slack channels in one afternoon. The migration script runs fast at first, then hits `429 Too Many Requests`. An engineer suggests creating extra keys and spreading the calls across them.

More keys add no capacity. The Claude Tag API, in beta for Claude Enterprise organizations, gives each organization two budgets that all of its keys share. A budget permits a burst and then refills steadily:

| Budget | Requests | Burst | Refill |
| --- | --- | --- | --- |
| Reads | Every `GET` | 120 | 2 per second |
| Changes | Every `POST` and `DELETE` | 60 | 1 per second |

Exhausting either one yields `429`. Both are separate from the organization's other Admin API limits. For a long run, the script should pace its changes near one per second and its reads near two.